A support team lead remembers an agent that her group retired last spring. It is missing from the list that her Terraform configuration produces, and she wants to see it again next to the active ones.

The likely cause is a default in the `anthropic_beta_bedrock_agents` data source of the Anthropic Terraform provider (public beta). Its `include_archived` argument is a Boolean that includes archived agents in the results, and it defaults to false. An archived agent stays out of `items` until she sets the argument to true:

```hcl
data "anthropic_beta_bedrock_agents" "with_archived" {
  include_archived = true
}
```

With archived agents in the list, she can tell them apart by the `archived_at` attribute of each item. It holds the time when the agent was archived and is null for an agent that is not archived.